A Claude user who keeps several projects and wants one of them to contact the rest can now allow that. The Claude changelog says the user can let a single project message their other projects, a capability offered in beta to people on the Pro, Max, and Ultra plans. The changelog's title for this change is "Projects can now message each other."